**Go SDK: where's the agents API for Claude Managed Agents?**

In the Anthropic Go SDK, the beta Managed Agents API for agents is here:

```go
client.Beta.Agents
```

`Beta` and `Agents` are both capitalized, which differs from the lowercase `client.beta.agents` of the Python, TypeScript and Ruby SDKs. There are also no parentheses, unlike `client.beta().agents()` in Java and Rust. The Go event types are named `BetaManagedAgents*`, so each name starts with `BetaManagedAgents`. Searching the GitHub repository `anthropics/anthropic-sdk-go` for that prefix will turn them up, and the repository is also where to read the exact method signatures. Managed Agents support in the SDK is beta.